`/legal-clinic:supervisor-review-queue` is the command that runs the professor's review queue in Anthropic's legal-clinic plugin, in clinics that chose the "formal review queue" supervision style. With no arguments it shows what is waiting, by urgency and by student. It accepts `--approve ID`, `--return ID 'note'` or `--edit ID`, where the ID names a queue item such as `Q-003`.

```
/legal-clinic:supervisor-review-queue
```

```
/legal-clinic:supervisor-review-queue --approve Q-003
```